SEP-932, the Specification Enhancement Proposal on Model Context Protocol (MCP) governance created on 2025-07-08, defined a hierarchy with four levels: Contributors → Maintainers → Core Maintainers → Lead Maintainers. The proposal explained that this model was picked because it was effectively how project decisions were already being made. It also stated that governance would continue to evolve in the best interest of the project, and SEP-932 itself, being a historical record, does not show later changes.